"Legal basis cited" is the part of the triage memo in which the cease-desist skill of Anthropic's claude-for-legal ip-legal plugin lists the authorities invoked by the sender of a cease-and-desist letter. Each citation gets two inline tags. One is `[SME VERIFY: applicability / currency / jurisdiction]`. The other records where the citation came from: `[Westlaw / user provided / model knowledge — verify / web search — verify]`. The template warns, "Do not rely on any citation here without independent check."